During setup, the only lawyer at a young startup is asked for three documents. She can supply the privacy policy, but the company has no standard contract template for data handling.

The cold-start-interview skill in the privacy-legal plugin, part of Anthropic's claude-for-legal repository, reads three seed documents: a privacy policy, a DPA (data processing agreement) template, and one reference PIA (privacy impact assessment). When the user can't produce the DPA template or the reference PIA, the skill tells Claude to flag it as a gap after writing the practice profile.

For a missing DPA, the wording both warns and offers help:

> "You're running without a standard DPA — first time a customer asks, you'll be negotiating from scratch. Want to draft one?"